**Q: "esptool not found" on Windows when I run it by hand, outside m5-onboard. Fixes?**

This happens when the folder that `pip install --user esptool` installs into isn't on PATH. The m5-onboard skill in the cwc-makers plugin offers three fixes, and any one of them is enough:

1. Re-run the Python installer and tick "Add Python to PATH".
2. Add `%APPDATA%\Python\Python3XX\Scripts` to PATH through System Properties → Environment Variables.
3. Invoke esptool as a Python module, which always works regardless of PATH:

```
python -m esptool ...
```

These apply when you use esptool outside the skill or when other tools report the error. The skill itself doesn't need them, because its `detect.py` script checks that Scripts directory directly.